The plugin path tells Anthropic's directory which folder of a GitHub repository holds the plugin. It is given at submission time in the developer portal (claude.ai/directory/manage). When a plugin is one folder inside a larger repository, entering that folder limits the directory to reading and scanning it alone. Because of this, the repository doesn't need to be dedicated to the plugin. The folder can't be changed after submitting.